`OTEL_EXPORTER_OTLP_ENDPOINT`, `CLAUDE_CODE_DISABLE_1M_CONTEXT` and any proxy or base-URL variable need the user's approval at every non-empty value when an organization delivers them through Claude Code server-managed settings (Claude for Teams and Claude for Enterprise). This holds in sessions where Claude Code asks for approval, such as interactive sessions that fetch the settings with an API key, `CLAUDE_CODE_OAUTH_TOKEN` or a Claude apps gateway sign-in. The security approval dialog lists each such variable by name, so the user can see exactly what the policy wants to set.